After a month away from a library's catalog project, a part-time developer named Oskar can't remember which rules he set up for Claude, and he wants to switch one off without opening files.

The hookify plugin, from the anthropics/claude-plugins-official repository, creates hooks that prevent unwanted behaviors, and it provides four commands:

- `/hookify` creates hooks from conversation analysis or from explicit instructions.
- `/hookify:help` shows the plugin's help.
- `/hookify:list` lists all configured hooks.
- `/hookify:configure` enables or disables existing hooks interactively.

Oskar runs `/hookify:list` first to see everything he configured. Then he runs `/hookify:configure` and disables the hook he no longer wants. If he has forgotten how rule files or patterns work, `/hookify:help` explains them, and `/hookify` adds a new rule when he needs one.